**Why a client sees a half-working tool**

A consultant on a Claude Enterprise plan gave a client access to a planning tool he made in Claude. The client writes back that the panel showing data from a connected app doesn't load and the part that asks Claude for suggestions isn't responding either.

This is expected for people invited by email (a beta feature on Pro, Max, Ultra, Team, and Enterprise plans) from outside your organization. In a Claude artifact, parts that use your connectors, meaning links to connected apps, don't work for them. Parts that use Claude may not work.

Docs and sheets behave differently. Someone invited to a doc made with Claude Docs or a sheet made with Claude Sheets can ask their own Claude to work on it, within the access they were given. If the client mainly needs Claude's help on shared content, a doc or sheet fits.